**Getting a recurring, scannable status post from Claude**

To receive the same kind of report on a repeating timetable in a Slack channel, write one message to `@Claude` that says when to run and what to do. Spell out the format you want for the output so that each post is quick to scan:

```text
@Claude every weekday at 9am Pacific, read the open threads in this channel, check the tickets and pull requests linked in them, and post a one-line status per item. Skip anything with a ✅ reaction.
```

That message creates a scheduled job, one kind of Claude Tag routine. Such a job can run once an hour at most.